Nadia, an Enterprise Owner, switched off **Project coordinator** at **Organization settings > Projects** and was surprised that Claude kept working on tasks her developers had assigned earlier.

That is expected in Projects, the Claude Code public beta where Claude runs each task as a thread. On Team and Enterprise, turning the setting off doesn't interrupt threads that are already running. To stop them, Nadia asks members to act:

* **Cloud threads**: pause their projects with **Pause** in **Project settings > Advanced**, then resume them once **Project coordinator** is on again.
* **Threads on their own computer**: quit the desktop app or `claude remote-control`, whichever one they connected the folder with.